The result of a workflow run's thread marks the end of that thread's async-tool activity in Claude Managed Agents (beta). When the server accepts the result, it ends the thread's scripts and closes their calls. A developer may still be preparing an answer for one of those calls. A result sent for such a call can return 400 once the server has archived the thread.